Trigger and CI problems in Claude Code GitHub Actions do not change when inference moves to Amazon Bedrock, Google Cloud's Agent Platform, or Microsoft Foundry. They behave the same as when the Claude Code GitHub Action calls the Claude API, its default. General Claude Code GitHub Actions troubleshooting therefore applies, as does the FAQ of the `anthropics/claude-code-action` repository on GitHub.